**Q: Ran baseline plus one variant. The claude-api skill's full eval report header says "1 variant". No error anywhere. Where did my second run go?**

Check your directory names. The full report viewer, built by `build-report.mjs`, recognizes only variant directories named `baseline` or `v<N>`, where `<N>` is a number, as in `v1`. A directory with any other name is skipped silently, which explains why you saw no error and the header counted one variant instead of two.

Rename the offending directory to fit the pattern, then rebuild the report against `.claude/hillclimb/<flow>/`, with `<flow>` being your eval's name. Because the skip gives no warning, compare the header's variant count with the number you expect each time you open `report.html`, before handing it to anyone.